A survey builder animates a progress bar while Claude assembles a questionnaire through a tool. Since the team made that tool a strict tool call, the bar sometimes sits at zero and then jumps straight to full.

The Claude API allows this timing. In a Messages stream, the input of a strict tool call might arrive all at once at the end of the call, so the interface can't count on a steady trickle of `input_json_delta` fragments to measure progress. A spinner that starts at the block's `content_block_start` event suits this case better than a bar driven by fragment counts.

Two related rules apply to the same code. The `tool_use` block can stay open with no `content_block_stop` event, and the builder should run the tool only when the stop reason is `tool_use`.